A Java desktop writing assistant asks for a Claude API key on its settings screen. The key therefore exists as a string inside the running program, and the developer has been trying to push it into an environment variable so that the client will notice it.

The Anthropic Java SDK accepts a key directly through its client builder, so the detour is unnecessary:

```java
import com.anthropic.client.AnthropicClient;
import com.anthropic.client.okhttp.AnthropicOkHttpClient;

AnthropicClient client = AnthropicOkHttpClient.builder()
    .apiKey("my-anthropic-api-key")
    .build();
```

`AnthropicOkHttpClient.builder()` starts manual configuration, `apiKey()` sets the credential, and `build()` produces the `AnthropicClient`. The writing assistant passes the value from its settings screen where the placeholder `"my-anthropic-api-key"` stands. This is the manual alternative to `AnthropicOkHttpClient.fromEnv()`, which reads system properties or environment variables. The app should build one client and share it, because each client has a connection pool and thread pools.